Consider an agent that wants a different `tool_choice` on its fifth turn while running on a message thread, the beta Claude Messages API feature where continue requests send only new messages. The API rejects that continue request with a 400 and identifies the changed fields by name. Altering `thinking`, `model` or any other fixed field leads to the same result. The error is `thread_fingerprint_mismatch`, and the way to apply the new setting is a fresh create request carrying the whole conversation.